**Q: I hit my weekly spend limit on our company's Claude apps gateway. Does it clear at midnight my time, or seven days after I got blocked?**

Neither. Claude apps gateway spend caps reset at 00:00 UTC, whatever your local time zone is. Weekly caps reset on Monday, and monthly caps reset on the first of the month, so your weekly cap clears on Monday at 00:00 UTC.

Two things can keep you blocked past that point. Daily, weekly, and monthly caps are enforced independently, so you stay blocked if you're also over another one. And a cap set to `"0"` isn't lifted by a reset. An admin can unblock you sooner by raising the cap.